**Three questions about your terminal before touching a Compose stack**

Ask these before replacing the server API key of self-hosted Claude Managed Agents on Docker Compose. Does the stack have a custom project name? Export it in `COMPOSE_PROJECT_NAME`. Does it use extra Compose files? List them all, `docker-compose.yml` and any `docker-compose.override.yml` included, as in `export COMPOSE_FILE=docker-compose.yml:docker-compose.egress.yml`. Could the shell hold Anthropic connection values? Compose would pass them to the server, and the server would make model calls with them. To prevent that, run `unset ANTHROPIC_BASE_URL ANTHROPIC_API_KEY ANTHROPIC_AUTH_TOKEN` in the same terminal.